A low rate of advisor calls suits a lookup agent and shortchanges a coding agent. Research and lookup tasks do well with few consults, whereas coding tasks reliably earn back the price of asking a stronger model early. One executor (the model doing the task) that shows this split is Claude Haiku 4.5 with the beta advisor tool on the Claude API, type `advisor_20260301`. Its conservative reading of the default advisor guidance keeps calls suitably rare on research and sacrifices quality when the work is code.